**A gap between the prompt and the tool calls**

An administrator reading a Claude for M365 session at a custom OpenTelemetry collector may see a prompt followed by tool calls, with no trace of a choice the user made in between. When Claude asks the user something in Excel, PowerPoint, Word, or Outlook and presents a set of answers, neither side of that exchange is in the record rebuilt from spans. Both the clarifying questions with answer choices and the responses to them are left out.